A Claude Desktop session behind an LLM gateway may assume 200K tokens for one model and 1M tokens for another, depending on the model ID. The 1M figure applies when the session recognizes the model as natively having a 1M context window. The 200K figure covers every other ID that lacks `behavesAs`, unrecognized IDs among them, and it covers all models on app versions before 2.19675.0. These rules describe the model picker's standard entry.